Eight `anthropic_beta_claude_tag_` data sources in the Anthropic Terraform provider read Claude Tag objects (beta API, Claude Enterprise organizations only), in four pairs:

- `anthropic_beta_claude_tag_slack_channel` reads one channel; `anthropic_beta_claude_tag_slack_channels` reads the channels set up in a workspace.
- `anthropic_beta_claude_tag_slack_workspace` reads one workspace; `anthropic_beta_claude_tag_slack_workspaces` reads your workspaces that are set up.
- `anthropic_beta_claude_tag_bundle` reads one Bundle; `anthropic_beta_claude_tag_bundles` reads your organization's Bundles.
- `anthropic_beta_claude_tag_bundle_target` reads one Bundle target, which attaches a Bundle to a channel or workspace; `anthropic_beta_claude_tag_bundle_targets` reads a Bundle's targets.